**Locating the exact edits behind a preserved-thinking break**

Output such as `system[0] changed at char 78` points to the position where a system prompt differs between two Claude API requests. Likewise, `messages[0] (user) content[0] (text) changed` flags altered text in the opening user message, and `messages[2] (user) content[1] (text) removed` flags a text block that vanished. Each is a single edit of the kind that invalidates later `thinking` blocks on preserved-thinking models like Claude Fable 5.1. These are attribution lines, produced by running `prefix_diff.py` on the pair of requests where a conversation first breaks.